**Why matching on class is not enough in anthropic-sdk-ruby**

Code that narrows a response value by its class may still be holding data this version of the Anthropic Ruby SDK does not know, so where it matters it should also look at `type` or the generated constants. This happens because an unfamiliar `type` in a union of models gets a best-effort fit to the closest known variant class, keeping the raw String in `#type` and the extra fields in `#to_h`. Unfamiliar enum members become raw Strings, and a value matching nothing at all is left as a Hash. Behind all of this are the SDK's converters, which never raise on unmodeled response data.